An architecture firm's gateway stays completely silent while a long answer is being prepared, sending no keep-alive pings, and Claude Desktop gives up before the response arrives. The network administrator, Greta, has been telling staff to break their requests into smaller pieces.

A managed setting addresses this directly. `inferenceStreamIdleTimeoutSec` is Claude Desktop's stream idle timeout key, and in v6.28899.2 (2026-11-19) it began also lengthening the wait for a gateway that sends no keep-alive pings. Greta can raise the value in the firm's configuration, and devices on that version will wait longer for the quiet gateway.

There is a ceiling in one place. On the Code tab, values above 900 add nothing, so a value of 1800 gives Code sessions no longer a wait than 900 does. Devices that haven't been updated yet don't have the new behavior for ping-less gateways.